`session_id` is the only path parameter of List Session Threads, an endpoint of the Claude API's beta Managed Agents API on Amazon Bedrock. It is a string holding the ID of the session whose threads should be listed, and it sits in the URL between `sessions` and `threads`:

```
GET /anthropic/v1/sessions/{session_id}/threads
```

An example of such an ID is `sesn_011CZkZAtmR3yMPDzynEDxu7`. The endpoint's paging inputs, `limit` and `page`, are optional query parameters and are not part of the path.